Because feature information for a Claude model may arrive as `None` in the Anthropic Python SDK, a safe feature check has two steps. First, confirm that a typed object is present. Second, follow the path to the feature and read the `.supported` flag at its end. The field that needs this guard on a Models API model object is `capabilities`:

```python
m = client.models.retrieve("claude-opus-4-8")
if caps := m.capabilities:
    has_structured = caps.structured_outputs.supported
```